A designer who types "review this design", "critique this mockup" or "what do you think of this screen?", or who shares a Figma link or a screenshot for feedback, is using the listed triggers of a skill in Anthropic's Design plugin. The explicit route is a slash command that takes a Figma URL, a screenshot or a description as its argument. Both routes lead to the design-critique skill, found in anthropics/knowledge-work-plugins and invoked as `/design-critique`.